Endpoint support for a customer's OAuth access token in Claude Platform Linked billing (beta) is narrow. The token works on `/v1/messages`, `/v1/chat/completions`, `/v1/messages/count_tokens` and the Models endpoints, and nowhere else. Any request to a different endpoint is sent as your operator service account. So is any request that you pay for yourself, even if it targets one of the endpoints that the token could reach.